# Troubleshooting Get Service Account Workspace Member (Claude API)

These entries cover `GET /v1/organizations/workspaces/{workspace_id}/service_accounts/{service_account_id}`, the Claude API call that fetches a service account's membership in a given workspace.

**The call does not work with my Admin API key.**
Admin API keys are not accepted on this route. It needs an OAuth access token with the `org:admin` scope. Run `ant auth login --scope org:admin` to get one, or obtain it through a workload identity federation (WIF) rule, and send that token in place of the key.

**The response is 400.**
Check whether the workspace named by `workspace_id` has been archived. An archived workspace makes this endpoint return 400.

**The response is 404.**
Check the service account named by `service_account_id`. When the service account itself is archived, the endpoint returns 404. The two archive cases have different codes: 400 for the workspace and 404 for the service account.

**A membership came back, but nobody added this service account to the workspace.**
See whether the workspace is the default workspace and whether the record shows `implicit: true`. For the default workspace, the endpoint returns an implicit membership when the service account has no explicit one. This is expected behavior, and the `implicit: true` value marks a membership that was not explicitly added.

**The default workspace did not return the implicit membership.**
The service account was probably added to the default workspace explicitly. In that case the explicitly added membership is what the endpoint returns, together with the role assigned to it.